**Is there an official way to use the Claude API from a terminal without writing a program?**

Yes. Anthropic's command-line tool for the Claude API is called `ant`. It exposes every API resource as a subcommand, so you reach the Messages API, for example, through `ant messages create`. On top of the calls themselves, `ant` provides output formatting, response filtering, and input from YAML or JSON files, which lets you keep a request in a file instead of typing it out each time. Once you have installed the binary and authenticated (`ant auth login` does this through the browser), you can send requests to Claude straight from your shell.